The ticketing platform for a chain of small theaters needs a seat-hold endpoint. Its engineer wants a single agent to write all of it, with a stronger model to ask when stuck. He assumes that leaving helpers unmentioned in the configuration means there will be none.

In Claude Managed Agents (beta), that assumption is wrong. Inside a `multiagent_20261001` block, `subagents` and `workflows` are both on by default. An agent that should do the work itself and only consult an advisor, the model its primary thread can ask for mid-turn guidance, has to disable both explicitly. In the Python SDK:

```python
agent = client.beta.agents.create(
    name="Backend engineer",
    model="claude-sonnet-5-6",
    system="You implement backend features end to end.",
    multiagent={
        "type": "multiagent_20261001",
        "advisor": {"type": "enabled", "model": "claude-opus-5-6"},
        "subagents": {"type": "disabled"},
        "workflows": {"type": "disabled"},
    },
)
```

The advisor still works with delegation switched off, because it does not depend on a roster.